A plumbing contractor has finished a routine that chases unpaid jobs every Friday. He wants Claude to pick it when he says "who hasn't paid me," and he would rather not have to remember it each week.

The last step in the skill authoring reference of Anthropic's Small Business plugin is registration. The new skill is added to the routing table of `smb-router`, the plugin's router, with the trigger phrases the owner actually uses and any connector the skill requires. The connector field matters because the router refuses to route to a skill whose required connector isn't connected. If the task recurs, as the contractor's does, a schedule is then offered. In the reference's words, scheduling is what turns "a skill I could run" into "something that happens without me."